**Q: Can an issuer name in Workload Identity Federation contain dots, like `idp.prod.east`? And how long can it get?**

Dots aren't allowed. On Claude Platform, Workload Identity Federation (WIF) applies one naming pattern to three resources: federation issuers, federation rules, and service accounts. The `name` of each has to match this regular expression:

```text
^[a-z0-9-]+$
```

That leaves lowercase letters, digits, and hyphens. Uppercase letters, spaces, underscores, and dots all fall outside the pattern. For your issuer, `idp-prod-east` is a valid replacement. As for length, a name needs at least 1 character and can run to 255 characters, so an empty name fails too.